A founder who speaks English and no Japanese is looking over the program of a past Tokyo event and notices a few talks labeled differently from the rest. He wonders whether he would have been shut out of those.

On the agenda of Code w/ Claude 2026 Tokyo, the label "presented in Japanese" marked the exceptions to a program that ran primarily in English. Two Founder stage talks carried it: "The last mile is the spec" by Hitoshi Tsuyuki and Sumiki Hori of Tsukumo Labs Inc., and "Code less, query more with sub-agents and data" by Kenta Yamamoto of primeNumber Inc. He could still have followed them, because live simultaneous interpretation worked in both directions throughout the event. Office hours were held in English, so those would have been in his own language.